# Worked example: handing an EFS storage setup to an AWS engineer

Priya, an Organization Admin, has used the Admin API to register a new Amazon S3 bucket for customer-owned storage. This feature of Enterprise Frontier Safeguards (EFS, in beta on Claude Platform) holds Sealed Safety Data in her company's cloud account. Tomás will create the AWS resources with Terraform.

**Getting the file.** The setup file comes from the Claude Console even on the API route. Priya opens the Data retention page, picks **Organization** at the top, clicks **Finish setup** next to her bucket, and goes as far as **Create in AWS**. She saves the file and commands, which hold her values and won't be displayed after **Test setup** passes, then sends both to Tomás.

**A region mismatch.** Tomás notices that the file's header names a region other than `eu-west-1`, the one entered in the dialog. He creates everything in `eu-west-1`, because the dialog's region governs. He also has an older setup file on hand and leaves it unused: a new bucket takes only the dialog's file, which creates seven IAM roles.

**An existing folder.** Tomás maintains the Terraform folder of an earlier setup that passed **Test setup** and uses fixed role names like `anthropic-efs-ingest`. A seven-role file applied there would delete those roles and end Anthropic's access, so he touches neither that setup nor its storage destination, and starts in an empty folder.

**The apply.** He runs the commands without modifying the file and reads the plan before typing `yes`, as he will on every later apply. This first plan destroys nothing, so he continues. Any destroy would have meant stopping. When he reports that he's done, Priya clicks **Test setup**.